Nadia is writing a troubleshooting runbook for an analytics team whose members authenticate to Claude Code in several ways. She wants to know which of them need an entry for `Anthropic profile login expired`.

That error appears only when the active credential comes from an Anthropic credential profile. A profile becomes active in one of three ways:

* the user selects it with the `ANTHROPIC_PROFILE` environment variable
* Claude Code discovers it as the active profile in the Anthropic configuration directory
* Claude Code wrote it when the user signed in without an API key

Sessions that authenticate with an API key, a bearer token such as `ANTHROPIC_AUTH_TOKEN`, or a third-party provider never see this message. Nadia can leave those teammates out of the entry and limit it to people using a profile.